About 90% of the quality for 10% of the setup work is how the Claude Academy course "Claude with Amazon Bedrock" sums up one extraction method relative to a dedicated JSON schema. That balance suits most cases where structured data is needed from Claude without the overhead of managing schemas, though not critical production extraction, complex nested data or work requiring the highest possible accuracy. The method is the flexible schema approach, built on a generic `to_json` tool whose structure comes from the prompt.